# How to protect an MCP server for Claude with an API key

Of the three sign-in options that Claude supports for MCP servers (API key, OAuth, and no sign-in), the API key fits when the only goal is to block outsiders. A staff handbook search is a typical case. It takes less setup than OAuth, which is the option to pick when the server must also know who each user is.

**1. Generate the key.** An API key is a long password for the server, and you create it once. In Python:

```python
import secrets

print(secrets.token_urlsafe())
```

**2. Store it.** Put the value somewhere your MCP server can read it.

**3. Enter it in Claude.** The person who sets up the MCP server in the Claude app or in Claude Code types in the key. From then on, Claude sends it with every request to the server.

**4. Check it on every request.** Claude only carries the key and never verifies it. Your code has to read the key from a request header, compare it with the stored copy, and refuse any request that fails the comparison.

**A limit to plan around.** On Team and Enterprise plans, an Owner enters a single API key in the Claude app, and all members share it. Requests from different coworkers therefore carry the same secret. Don't rely on the key to identify a person. If a tool later needs to record who acted or to show someone their own data, move the server to OAuth, where each person signs in with their own account.